Opening the grader's code, the configuration and the case data tells a reviewer what a Claude API eval really does. A written description in the README is not the evidence to go by, however clearly it explains the intended design. If the question is whether categories are balanced, for example, the answer comes from loading the cases. Working from code, config and data is the rule for every item on the eval health checklist.